Printing your Claude organization's batch rate limits from Python takes a single loop and no cursor handling, as the Anthropic Python SDK pulls additional pages when needed. Guard `entry.models`, which may be null, and read `type` and `value` from each item in `entry.limits`. An Admin API credential is required.

```python
client = anthropic.Anthropic()

for entry in client.organization.rate_limits.list(group_type="batch"):
    names = ", ".join(entry.models) if entry.models else "no model list"
    for limit in entry.limits:
        print(entry.group.type, names, limit.type, limit.value)
```

The Rate Limits API method behind the loop is `client.organization.rate_limits.list`, filtered by `group_type`.